**First time using the Claude API's organization endpoints. What information do I need to supply to remove a service account from a workspace?**

You supply two IDs, both as path parameters, which are values placed directly in the URL. For the Delete Service Account Workspace Member endpoint they are both strings:

- `workspace_id`: the ID of the workspace.
- `service_account_id`: the ID of the service account.

They slot into the path in that order:

```
DELETE /v1/organizations/workspaces/{workspace_id}/service_accounts/{service_account_id}
```

Workspace IDs are tagged as `wrkspc_...` and service account IDs as `svac_...`, which helps you avoid swapping them. Beyond the two IDs, the request needs an OAuth access token with the `org:admin` scope; Admin API keys are not accepted.